# Code review: a script that adds a Docker Compose host to a Claude Enterprise MCP tunnel

This script is meant to join a second host to an existing MCP tunnel. According to its author, the machine already runs another tunnel stack from a directory called `mcp-tunnel`, and setup and renewal will be added next.

```bash
mkdir -p mcp-tunnel/config && cd mcp-tunnel
cat > .env <<'EOF'
TUNNEL_ID=tnl_01...
TUNNEL_DOMAIN=abc123.tunnel.anthropic.com
EOF
mkdir data
docker compose up -d
```

**Directory name.** Pick another install name. Reusing `mcp-tunnel` replaces the existing stack's containers and can overwrite its files.

**Incomplete `.env`.** Two variables are missing: `PROXY_IMAGE`, which points at the `tunnel-gateway` image digest, and `TUNNEL_CLIENT_IMAGE`, which points at the `tunnel-client` image digest. All four values come from the file on the first host, meaning the one set up first.

**The `data` directory.** Replace the plain `mkdir` so that the mode and ownership are set:

```bash
sudo install -d -m 0700 -o 65532 -g 65532 data
```

**Missing files.** Nothing copies `docker-compose.yaml`, `config/`, `data/tls.crt` or `data/tls.key` from the first host. Both TLS files then need owner `65532` and mode `0600`, and any transfer copy must be deleted.

**No connect token.** Request one named for this host from an Owner or Primary Owner. Read it with `read -rs TOKEN`, then write it with mode `0400` and owner and group `65532`:

```bash
printf %s "$TOKEN" |
  sudo install -m 0400 -o 65532 -g 65532 /dev/stdin data/connect-token
```

**Planned follow-up.** Drop both additions, because an added host doesn't run setup or schedule renewal. Do confirm the Docker Compose prerequisites, including this host's IP allowlist entry and outbound connections.